**Q: What does the request body actually look like when you add an instruction mid-chat and keep prompt caching working? And could that instruction include a PDF?**

Here is the Claude API shape:

```json
"system": [{"type": "text", "text": "<stable core>", "cache_control": {"type": "ephemeral"}}],
"messages": [
  ...history,
  {"role": "user", "content": "..."},
  {"role": "system", "content": "Terse mode enabled - keep responses under 40 words."}
]
```

The system block carrying `cache_control`, the marker that sets a cache breakpoint, is sent byte for byte as before. The new operator instruction goes last, after the history and the newest user turn, so nothing in the cached prefix changes.

A PDF won't work there, because the content of a mid-conversation system message can only be text. The pattern needs a supporting platform and model, such as Claude Opus 4.8 or Claude Fable 5.1, and no beta header. Claude Sonnet 5 doesn't offer it.